**Following up on a Claude Tag routine post**

A routine post is a message Claude publishes in Slack when a Claude Tag routine, a job on a schedule, runs. To follow up on one, write a reply under the post and mention `@Claude` in it. The method is the same for any routine post, such as a daily standup summary, a weekly digest, or an alert diagnosis.